**Personalizing the Train the Trainer deck**

A facilitator preparing an AI Fluency session for pK-12 educators can add a personal touch to the workshop slides. The browser is where that personalization gets saved. In the AI Fluency for pK-12 Train the Trainer deck on Claude Academy, the slide that offers this option is the one titled "Meet your facilitator".